**I run Claude Code from scripts and through the Agent SDK. How can my code detect that a run failed because the Claude account was suspended?**

Check for the structured error code `account_on_hold`. Claude Code reports that code for a suspended account in non-interactive mode (the `-p` flag) and in the Agent SDK. It corresponds to the message `Your account is on hold`.

Don't handle it by signing in again with the same account, since the hold sits on the account rather than the login. Someone needs to view or appeal the hold at https://claude.ai/restricted, or switch to another account or API key that isn't affected. Versions before v2.1.235 reported a held account as `Login expired · Please run /login`.